**Q: My team runs Claude Code on Amazon Bedrock with AWS SSO, and I keep re-authenticating by hand. Can Claude Code renew credentials by itself?**

Yes. Claude Code on Amazon Bedrock supports automatic credential refresh for AWS SSO and for corporate identity providers. You turn it on by adding a setting to your Claude Code settings file, and there are two to choose from: `awsAuthRefresh` and `awsCredentialExport`. Each holds a command that Claude Code runs for you, but they fire under different conditions. `awsAuthRefresh` runs only once Claude Code finds your AWS credentials expired. `awsCredentialExport` runs at session start and on every credential reload, whether or not the credentials in the AWS default credential provider chain are still valid. For an SSO sign-in that updates your `.aws` directory, `awsAuthRefresh` is the one that fits.